**Covering clients that can't load MCP skills**

Some Claude chats and some Claude Code setups can't load skills from an MCP server, yet they can still get the server's list of tools. Suppose a server adds a skill that fills PDF forms and already has a tool for that job. Removing the tool would leave those clients without either one. The tool belongs in the `tools/list` response alongside the new skill, and calls to it should be accepted whether or not a request declares the Skills extension.